**Q: Is there a way to point one EFS customer's retained data at storage they own, and what has to happen first?**

Yes, through the data controls API, which is in beta. A platform offering Enterprise Frontier Safeguards (EFS) on Claude Models on Google Cloud (Google managed) uses it to set the end customer's key and bucket on that customer's user profile. Ask your Anthropic account team for the full steps before trying it. Two conditions come first: the end customer proves ownership of the Google Cloud project that holds the key or bucket, and Anthropic approves the end customer. Until both are met, an attempt to set the key or bucket returns a 400 error.